`agent.message`, in its buffered form, holds the authoritative version of assistant text on a Claude Managed Agents stream, whether or not live previews are enabled. Live previews are incremental text fragments sent while the model is generating, and they are an optional display aid layered on top of the stream. A consumer such as a logger or a backend job can skip every preview event and lose nothing, because the stream it receives remains complete and correct.